**What Salesforce in Claude is and what it contains**

Salesforce in Claude is a plugin, meaning a bundle of skills and connectors installed together. Salesforce built it to bring an organization's Salesforce data and workflows into Claude.

The larger part of the bundle is a set of 37 sales skills, which Salesforce also wrote. They cover workflows such as renewal prep, QBR (quarterly business review) decks, pipeline coverage and meeting follow-up. An account executive with a renewal coming up, or a manager who needs to review pipeline coverage, is doing the kind of work that these skills were built for.

Two connectors come with the skills, one for Salesforce and one for Slack. A connector is the link between Claude and an outside service. Because both are packaged in the plugin, it works without anyone having to connect each service separately. The organization's admins still activate and configure the Salesforce MCP (Model Context Protocol) connector during setup.

Availability has two limits. The first concerns who can get it. The plugin is in beta and is offered on all paid Claude plans, but a paid plan alone is not enough, because Salesforce must approve the organization through its beta sign-up. The second concerns where it runs. It currently works in chat and in Claude Cowork (web and desktop), so a team should plan to use it on those surfaces.